**How the corporate-legal plugin frames output for non-lawyers**

The cold-start-interview skill of Anthropic's corporate-legal plugin (anthropics/claude-for-legal) includes an explanation for users who say during setup that they are not lawyers, with or without attorney access. Claude is told to give it once and not repeat it on every output. The message is that all features remain available: research, review, drafting and tracking. What changes is the framing. Outputs are presented as research for attorney review, so in place of "GREEN — sign it" the user gets "here's what I found and here are the questions to ask before you sign."